Homeowners use a renovation planner over several months. Last Tuesday one couple settled on oak flooring and ruled out moving the sink. Today the Claude-based assistant, which already searches the web for products, asks them about both again.

An agent that must remember earlier sessions needs the memory tool on Claude Platform, which persists state across conversations. It goes in the same `tools` array as whatever the agent already has:

```json
{
  "tools": [
    { "type": "web_search_20260209", "name": "web_search" },
    { "type": "memory_20250818", "name": "memory" }
  ]
}
```

Web search continues doing the work, and memory carries facts from one conversation to the next. The planner is an instance of a project assistant that tracks decisions made last week. A support agent recalling a customer's earlier issues is built the same way.